`-p` runs, background sessions, agent teammates' split panes, Desktop routines and, by default, the Agent SDK are the places where Claude Code v2.1.337 or later denies an action instead of asking for approval when auto mode can't check it. That happens when server-side checks don't reach the session and the API rejects Claude Code's fallback classifier requests. Denial also replaces the prompt when `autoMode.soft_deny` or `autoMode.hard_deny` rules come from managed settings or the `--settings` flag.